**Q: What exactly has to be true for Claude Managed Agents sessions to run in a workspace with Anthropic Human Review turned off?**

With Anthropic Human Review (Anthropic's team reviewing safety monitoring findings) off, three conditions must all hold:

* You use Claude Platform directly rather than through a cloud provider.
* The workspace uses Enterprise Frontier Safeguards (EFS), which lets you bring your own storage and do your own review, and it uses EFS for your own organization rather than to offer it to your customers.
* No user profile is attached to the workspace.

Missing any one means Anthropic's Claude Managed Agents service won't run sessions in that workspace. A workspace with review turned off but without EFS, for instance, fails the second condition.